A 400 from the Claude API's Get Chat Project Usage endpoint can come from mixing sort options with grouping or certain filters. If a request contains `group_by[]`, or filters on `user_id` or `rbac_group_id`, it cannot also send `order_by`, or `order` on its own. Outside those cases, rows sort ascending by project ID, and `order=desc` reverses them. The sole valid sort field is `project_id`, so any other `order_by` value fails as well. The endpoint serves Claude Enterprise organizations with a `read:analytics` key.

```
GET /v1/organizations/analytics/apps/chat/projects?date=2026-03-02&order=desc
```